**`status` and `include_archived` arguments of `anthropic_beta_deployments`**

`status` is an optional argument of the `anthropic_beta_deployments` data source in the Anthropic Terraform provider, which lists Claude Managed Agents deployments. It accepts `active` or `paused`, and leaving it out returns deployments in both states. A separate Boolean, `include_archived`, adds archived deployments when true and defaults to false, which excludes them. The two arguments cannot be combined.

```hcl
data "anthropic_beta_deployments" "paused" {
  status = "paused"
}
```